An event planner's guest list comes out of a script looking flat. She would like the heading cell bold and red on a yellow background, centered, with a wider first column so names fit. The xlsx skill in the excel-demo of the anthropics/claude-agent-sdk-demos repository handles this with three classes from `openpyxl.styles`: `Font` for text style, `PatternFill` for the cell background and `Alignment` for position.

```python
from openpyxl import Workbook
from openpyxl.styles import Font, PatternFill, Alignment

wb = Workbook()
sheet = wb.active
sheet['A1'] = 'Hello'

sheet['A1'].font = Font(bold=True, color='FF0000')
sheet['A1'].fill = PatternFill('solid', start_color='FFFF00')
sheet['A1'].alignment = Alignment(horizontal='center')

sheet.column_dimensions['A'].width = 20
wb.save('output.xlsx')
```

Each style object is assigned to the matching cell attribute. The width is set on the column itself through `sheet.column_dimensions['A'].width = 20`. The skill names openpyxl as the library best suited to formatting work like this.